Marcus tracks public reaction for an airline's social media team and has Claude label tweets as positive or negative. His prompt holds one sample tweet with its label, a plainly happy one. That sample says nothing about passengers who write cheerful words and mean the opposite.

Multi-shot prompting fits his problem. The term means giving Claude multiple examples, each a sample input paired with its ideal output, in the same prompt. It suits tricky scenarios such as sarcasm in sentiment analysis. Marcus keeps the straightforward pair and adds a sarcastic one:

```
<sample_input>
Great crew and we landed early. Thank you!
</sample_input>
<ideal_output>
Positive
</ideal_output>

<sample_input>
Oh yeah, I really needed a flight delay tonight! Excellent!
</sample_input>
<ideal_output>
Negative
</ideal_output>
```

The prompt now demonstrates both the ordinary case and the one where the words and the meaning disagree.